A firmware team for smart thermostats keeps its flashing procedure and test conventions as skills in Git. A build step copies them into every new agent session on Claude Managed Agents, and the copies drift out of date.

Since August 7, 2026, sessions have been able to load skills straight from a GitHub repository. When a session mounts a repository, any skills in that repository's root `.claude/skills` directory are discovered automatically at session start. The team moves its skills there, mounts the firmware repository in each session, and deletes the copy step.

Three details shape the setup. The directory is the `.claude/skills` at the repository's root. Discovery happens when the session starts. The skills are available to the agent for that session, so each session that needs them mounts the repository.